**The keybinding block from `/terminal-setup` for Zed**

`/terminal-setup` in Claude Code prints a specific keybinding block whenever it can't update Zed's `keymap.json` itself. The block uses the `Terminal` context and binds `shift-enter` to the `terminal::SendText` action with the text `\u001b\r`. Add it as an entry in the keymap array, which is the file's top-level value, at the path the message names:

```json
{ "context": "Terminal", "bindings": { "shift-enter": ["terminal::SendText", "\u001b\r"] } }
```